After a merger, two incident-response teams pool their tabletop-exercise archives. An engineer copies stored Claude Mythos 5.2 conversations from one team's account, deletes the reasoning entries that look empty, and continues the exercises using the other team's unrelated account.

Both steps are mistakes. Claude Mythos 5.2 `thinking` blocks go back to the API unchanged on every turn, and that includes the empty ones, so the import script should store and resend them exactly as they were received.

The account matters too. The API drops Claude Mythos 5.2 thinking blocks that another account produced, which means the resumed exercise runs without them. Each stored conversation should be replayed through the account that produced it, or through an account linked to that one. Recording the originating account next to each archived conversation lets the replay code pick the right one.